A retailer has committed its engineering spend to Microsoft Foundry. Its cloud administrator, Oksana, discovers at month's end that a few laptops ran Claude Code against other services, and so far her only remedy has been asking people to reconfigure.

Provider restrictions solve this per machine. Claude Code reaches Claude through an API provider, such as Claude for Teams or Enterprise, Claude Console, Amazon Bedrock, Google Cloud's Agent Platform, or Microsoft Foundry. The setting `allowedProviders` limits which API providers a machine may use.

Two conditions apply. The key is set in endpoint-managed settings, the policy deployed to the device. It also requires Claude Code v2.1.285 or later, so Oksana confirms the installed versions across her fleet before depending on it.